**Displaying an eval case that contains its own code block**

A user message to a Claude coding assistant often includes a three-backtick code block. Wrapped in a three-backtick fence for review, such an input can close the block early. Making the fence longer than the longest backtick run in the text prevents that:

`````markdown
## case-7
````
Explain this:
```
x = y + 1
```
````
`````

The rule is part of the default markdown review file for eval inputs, which opens with a table (`id`, `tags`, `expected`, path of any attached file) and then gives each case its own section with the input fenced.